Sam, a site reliability engineer, set `ANTHROPIC_BEDROCK_SERVICE_TIER=flex` for the whole team to adjust the balance of cost and latency in Claude Code on Amazon Bedrock. One teammate has `CLAUDE_CODE_USE_MANTLE=1` set and reports that the change made no difference.

That matches how the variable works. Claude Code sends its value as the `X-Amzn-Bedrock-Service-Tier` header on every Amazon Bedrock Invoke API request from a session that has the variable. Its model access checks are the exception and go without the header. Setting the variable has no effect on requests to Mantle, the Bedrock endpoint that serves Claude through the native Anthropic API shape, or on requests through a Claude apps gateway.

Sam can have the teammate run `/status`, where the provider line shows `Amazon Bedrock (Mantle)` when Mantle is active. Tier availability also varies by model and region.